Every time a model runs and declines within a turn, a Claude API response made with the beta `fallbacks` parameter (server-side refusal fallback) records one switch point. Printing those handoffs in TypeScript means walking `response.content` and picking out the blocks whose type is `"fallback"`:

```typescript
for (const block of response.content) {
  if (block.type === "fallback") {
    console.log("declined:", block.from.model, "continued:", block.to.model);
  }
}
```

On sticky turns the loop prints nothing, since those turns contain no `fallback` block.